Results on synthetic toy tasks often do not predict how a system behaves on messy real inputs, and the reverse also holds. An eval audit therefore benefits from setting a few tasks beside the user's production traffic or intended use case and stating any obvious gap at the start, which lets readers judge how far the numbers carry over. Claude is instructed to do this by the Phase 1 audit checklist (`references/audit.md`) of the eval-audit-and-sweep skill in Anthropic's cwc-workshops repository, in the check on realistic distribution and interaction shape.